# Troubleshooting live translation in Claude for iOS and Android

Live translation lets two people who speak different languages talk in person over one phone, with Claude displaying and speaking each translation. It is in beta on Pro, Max, and Ultra plans, in Claude for iOS (iPhone only) and Claude for Android. The symptoms below come from how the feature works.

**Translations play from the phone although my headphones are connected.**
This is expected. Live translation uses the phone's speaker and the phone's microphone whether or not headphones are connected.

**One of us missed what Claude said.**
Touch and hold that translation on the screen, then tap "Read aloud" to hear it again.

**I need to mute for a moment.**
Tap the microphone button. Don't lock the phone for this purpose, because locking it ends the conversation.

**The conversation ended when I switched to another app.**
Leaving the Claude app ends a live translation, as does locking the phone. Tapping the close button is the way to finish on purpose, but all three actions bring the conversation to an end.

**I can't find the conversation afterward.**
Look in your chats for an entry named after the two languages, for example "English and French."

**I opened the finished conversation and can't type in it.**
A live translation chat doesn't accept new messages once the session is over. You can still read it, share it, rename it, or delete it. To translate again, start a chat and ask Claude to translate.